Lindiwe is building the admin screen for a retail chain's internal portal, including a button that takes an employee out of a workspace. She wants a realistic fake reply for her mock server, so that she can finish the screen without removing any real colleagues.

The button will call Delete Workspace Member, a beta organization endpoint of the Claude API. Anthropic's example of an HTTP 200 response from it makes a suitable fixture:

```json
{
  "type": "workspace_member_deleted",
  "user_id": "user_01WxYzAbCdEfGhJkMnPqRsTu",
  "workspace_id": "wrkspc_01AbCdEfGhJkLmNpQrStUvWx"
}
```

In this example the user ID begins with `user_` and the workspace ID begins with `wrkspc_`, which helps Lindiwe tell the two apart at a glance while debugging. She has the mock return this body with status 200, and her screen reads `user_id` and `workspace_id` from it to show a confirmation message.